An airline caterer's IT group draws its Anthropic accounts as a tree, with a parent at the top and several Claude Console organizations below. One of them, home to a menu-rotation tool on Claude Platform on AWS, is about to join a beta, and the group expects any side effect to travel along the branches.

For Enterprise Frontier Safeguards (EFS, in beta), the tree is the wrong map. Accepting the EFS terms turns on the Compliance API, which records organization activity, for the accepting organization and for any other eligible organization linked to the same Verification Portal profile (https://portal.anthropic.com). An organization linked to that profile after acceptance can get the Compliance API too. It doesn't spread to a Claude Console organization's parent organization or to the other organizations under that parent. The group should list the organizations linked to its portal profile.